Six hex values make up the palette reserved for data in one of Anthropic's dashboard stylesheets. In order they are #4C72B0, #DD8452, #55A868, #C44E52, #8172B3 and #937860. Each is held in a numbered CSS variable, so the first, #4C72B0, is `--color-1` and the last, #937860, is `--color-6`. A comment labels the group "Accent colors for data". The stylesheet is the one in the build-dashboard skill of the Data Analyst plugin, published in the GitHub repository anthropics/knowledge-work-plugins.

```css
--color-1: #4C72B0;
--color-6: #937860;
```